# Prompt review: a search endpoint task for a Claude Code cloud session

A developer drafted this prompt for a Claude Code cloud session, the mode in which Claude works unsupervised on a GitHub repository in the cloud and opens a pull request when finished:

```
Improve the /api/search endpoint so it handles heavy traffic better.
```

**Comment 1: the goal can't be checked.** "Improve" is the kind of vague target that works poorly for a cloud session. Give criteria that are either met or not met, such as a request limit and a status code.

**Comment 2: nothing is marked as fixed.** The prompt should spell out both sides: what Claude is to change and what must remain as it is. As written, every part of the endpoint looks open to modification.

**Comment 3: the repository has no tests.** Consider adding a test suite. With one in place, Claude can more easily confirm that it actually completed the task, and it can use failures to find and correct problems while you are away. Here the prompt can ask Claude to write the tests first.

The revised prompt:

```
Add rate limiting to the /api/search endpoint.

The rate limiter should:
- Allow 100 requests per minute per API key
- Return 429 status when limit exceeded
- Reset limits after 60 seconds
- Track different API keys independently

Leave the response format for successful searches as it is,
and don't change other endpoints.

Use a TDD approach: write comprehensive tests first, then implement
the rate limiting logic to pass them.
```

TDD means test-driven development. The resulting pull request should contain both the tests and the implementation for review.